**Quick or Full: The Two Setup Paths in the product-legal Cold-Start Interview**

Anthropic's claude-for-legal repository includes a plugin called product-legal, meant for people who review product launches, marketing claims and feature risk. The plugin sums up this work as "the legal side of shipping." Its setup skill, cold-start-interview, sends people who work in another area to `/legal-builder-hub:related-skills-surfacer`.

The skill tells Claude to begin with a "fork-first" preamble, so called because it presents the choice between two setup paths before any other question. The preamble is limited to 3-4 short lines, and Claude is to show nothing further until the user has picked a path.

| | Quick setup | Full setup |
|---|---|---|
| Time | 2 minutes | 15 minutes |
| Covers | Role, review framework level (formal gate vs. advisory), product/practice context (consumer, enterprise or both) | The same, plus the risk calibration table, escalation matrix, review framework categories, house memo format and launch tracker integration |

The risk calibration table records what blocks a launch at the company and what ships.

On the quick path, Claude is instructed to ask only about the product area and Part 0 of the interview, which covers role, practice setting and integrations. Every other field in the configuration is written with a `[DEFAULT]` marker, including the launch review framework, risk calibration and marketing claims posture.

Choosing quick setup does not close off the longer interview. Two commands are available afterward:

```
/product-legal:cold-start-interview --full
```

```
/product-legal:cold-start-interview --redo <section>
```

The first runs the whole interview, and the second repeats a single part of it.